A backend developer maintains a huge Python application in which modules depend on each other in circles and startup pulls in a vast number of files. She doubts that a model could help with a tangle that deep.

Ramp tried this with Fable. In Office Hours with Boris Cherny, Ramp CTO Rahul Sengottuvelu said he threw the deep, critical problems in Ramp's large monolithic Python codebase at the model. He gave it two jobs. The first was to fix all of the import cycles. The second was to make the app lazy, because an enormous number of Python modules is involved when the app boots up.

By his account, Fable made a lot of progress on both, and a lot of the code was merged. He reported progress and did not say that either job was finished.